`input_memory_store_unavailable` is the `error.type` that a Claude Managed Agents dream reports when its input memory store was archived or deleted after the dream was created. Its counterpart, `input_session_unavailable`, covers an input session deleted after creation. Dreams, a research preview on the Claude API, are asynchronous jobs that rebuild a memory store from an existing store and past session transcripts. While a dream is `pending` or `running`, the API returns 400 for an attempt to archive the dream itself. That guard does not extend to the inputs, so their removal goes through and the dream fails.